Reusing one long-running session, a developer at a solar-panel installer flips several authorization settings in a row and can no longer tell which change caused which refusal.

His agents belong to a self-hosted Claude Managed Agents deployment, and a Keycloak realm accepts the workload authorization grants that the deployment signs. Tests that deliberately break the realm follow a fixed cycle, one change at a time:

1. Make the change in Keycloak.
2. Have the test agent, whose user holds the role of every scope, call a tool.
3. Check the session's deployment log for the expected result.
4. Undo the change.
5. Make the same call again, which must work.

Every call, including the one after the undo, needs a new session and a vault credential with every scope. All changes except removing a role can stop any agent in the realm.